**Payment stays with the host**

Taking payment and placing orders remain the job of the host application's own flow; the agent's part ends when `checkout` renders the cart for it. The same hands-off approach applies to several inherited pieces on the anthropics/commerce-agents packages. Skills arrive as unmodified copies. Fencing and provenance are supplied by the executor and runtime that the project imports, and they are kept on. Each process builds its prompt, tools, and index a single time. These are rules for code written by the commerce-builder plugin's `/scaffold-commerce-agent` command.